# Pull request: route the invoice eval through the real pipeline

**What changes.** The eval runner for our Claude invoice-dispute assistant no longer assembles its own Claude API request.

**Why.** The old runner copied the system prompt and model string out of the codebase and called Claude itself. That path bypassed our retry logic, our tool wiring and the step that assembles account context, so the scores described a simplified app that we do not ship. An eval has to exercise everything between the input arriving and Claude being called.

**How.** The runner now calls a thin test-mode wrapper around the app's entry point. The wrapper stubs exactly two things: the database write that files a dispute and the outbound email to the vendor. Both touch production. All other code stays real. We also considered calling the production endpoint with a test user ID, which keeps the true code path and attributes the activity to an isolated account that is simple to clean up, but the vendor emails would still have gone out.

**Attachments.** Following the claude-api skill's eval format, each invoice PDF is an input and is listed in `attachments` on the case's `results.jsonl` row. The dispute letter the model writes is an output and is listed in `attachments` on its trace turn.

**Testing.** The full set is expensive, so the pilot covered five inputs. The printed score looked plausible, yet the written rows showed `usage` at zero. That gap would have repeated on every case and usually cannot be rebuilt after a full run. After the fix, a row contains `model`, non-zero `usage`, its trace file and our guardrail fields.